An accountant, Adaeze, asked for Claude spend up to 14:45 UTC, yet the report says it ends at 14:00. She queried the Claude API's beta Get Cost By Dimension endpoint without a time bucket:

```http
GET /v1/organizations/analytics/cost?starting_at=2026-09-01T00:00:00Z&ending_at=2026-09-10T14:45:00Z
anthropic-beta: analytics-usage-cost-2026-08-24
```

Without `time_bucket_width`, the report covers whole hours, so each row's `ending_at` is the requested `ending_at` rounded down to the hour, here 14:00 UTC on 10 September. Had she omitted `ending_at`, the row would end at the earlier of now and `starting_at` plus 31 days, also rounded down to the hour. When a time-bucket width is set, a row's `ending_at` is the end of that row's bucket instead.

In every case the value is an RFC 3339 UTC timestamp and is exclusive: the instant it names is not part of the period that the row covers.